Writing `0.0.0.0/0` into `upstream.allowed_ips` switches off the MCP tunnel proxy's SSRF (server-side request forgery) protection completely. That list, kept in `config/mcp-proxy.yaml`, controls which upstream MCP server addresses the proxy may dial in an MCP tunnel on Claude Platform, currently in research preview. Avoid the entry outside of local testing. For a legitimate upstream address, use the narrowest CIDR that covers it, and retain the private ranges your other servers need, since the list replaces the RFC1918 default:

```yaml
upstream:
  allowed_ips:
    - 10.0.0.0/8
    - <narrowest-covering-cidr>
```